# Decision Guide: Choosing a Claude Model for a Multilingual Application

**Does the need for other languages narrow the list of models?** No. Every Claude model has multilingual support, which leaves the choice open on other grounds.

**What should drive the choice?** Compare the model tiers, such as Claude Fable 5.2, Claude Opus 5.6, Claude Sonnet 5.6 and Claude Haiku 5.5, and weigh multilingual quality against cost and latency (the time a response takes).

**Can published benchmark scores settle it?** They help with one part. Anthropic reports zero-shot scores on Global-MMLU, a test set covering 42 languages, with each score given as a percentage of the same model's English score. Claude Haiku 5.5 reaches 98.1% in Spanish and 87.0% in Yoruba, while Claude Opus 5.6 reaches 99.6% and 97.2%. All were measured with adaptive thinking at the `max` effort level. The figures show how languages compare within one model and are not meant for ranking models. Gaps below about 1 percentage point are within measurement noise.

**How is quality judged for your own application?** Write down success criteria first. Then run evaluations, built with general methods, that measure the output in each supported language separately. Those results supply the quality side of the comparison with cost and latency.

**Does the platform restrict the models?** On Amazon Bedrock, Amazon Bedrock (bedrock-runtime), Claude Models on Google Cloud (Google managed) and Microsoft Foundry, all models offer multilingual support through the Messages API. That is the sole API listed for the capability on those four platforms.